A sales operations analyst has a script that finds a recorded Zoom call and reads the download link for its file, but she plans to fetch that link bare and wonders whether anything else is needed.

Something is. The REST API recordings reference in the Zoom plugin, published in Anthropic's knowledge-work-plugins GitHub repository, notes that download URLs require authentication. A Zoom cloud recording is downloaded by taking the download URL from the recording files and calling it with an access token attached as a query parameter:

```bash
# Get download URL from recording files
GET {download_url}?access_token={token}
```

She substitutes the link for `{download_url}` and her token for `{token}`. The same reference lists `recording:read` as the scope for viewing and downloading recordings.